**The Claude Tag API keeps talking about "targets." Is a target a Slack channel, or something else?**

A Bundle target is the attachment itself. A Bundle is a named set of access for Claude, and every time it's attached to a Slack channel or workspace, that link is one Bundle target. The kind of place decides the reach. Attach Support tools to the support channel and Claude can use it in that channel. Attach it to the workspace and Claude can use it across that workspace, in private channels as well as public ones. One Bundle attached to three channels therefore has three targets. The Claude Tag API is in beta, for Claude Enterprise organizations only.